Deleting `speed` from direct API calls was only part of the cleanup for teams that remained on `claude-opus-4-8`. Agents in Claude Managed Agents could hold `speed: "fast"` for that model too, and each such agent needed an update. The model's fallback entry, used by fast mode requests under server-side fallback or the SDK middleware, also needed a check. All three tasks followed from fast mode being removed for Claude Opus 4.8 on November 30, 2026.